An e-learning company asks Claude Sonnet 4.6 to draft whole course workbooks, some running near 200K tokens. Its developer splits each workbook into halves and stitches the pieces together, and the seams show.

The split exists because the synchronous Messages API caps Claude Sonnet 4.6 at 128K output tokens. That ceiling belongs to one API, not to every way of calling the model. On the Message Batches API, Claude Sonnet 4.6 can produce up to 300K output tokens when the beta header `output-300k-2026-03-24` is supplied.

A 200K-token workbook therefore fits in one response if the job is submitted through the Message Batches API with that header. Two conditions matter: the higher limit is a beta capability, and it applies to batches only. Synchronous calls to Claude Sonnet 4.6 stay limited to 128K tokens.